**Claude answers, yet the console prints no span**

A hobbyist's chess-commentary bot gets replies from Claude through the Anthropic Python SDK, but no OpenTelemetry output appears. Three checks cover this. The tracer provider, the object that creates spans and passes them to an exporter, must be registered before the first call. The SDK should be the latest version (`pip install --upgrade anthropic`, plus `pip install opentelemetry-sdk` if it's missing). And `ANTHROPIC_OPEN_TELEMETRY` must not be `false`.

This ordering prints spans to the console:

```python
from anthropic import Anthropic
from opentelemetry import trace
from opentelemetry.sdk.trace import TracerProvider
from opentelemetry.sdk.trace.export import ConsoleSpanExporter, SimpleSpanProcessor

provider = TracerProvider()
provider.add_span_processor(SimpleSpanProcessor(ConsoleSpanExporter()))
trace.set_tracer_provider(provider)

client = Anthropic()
```

A `client.messages.create` call made after this setup shows one `anthropic.messages.create` span.